Claude Sonnet 5.5 (`claude-sonnet-5-5` on the Claude API) has the input and output profile "text and images → text". A prompt may contain written text as well as images, and the reply is text. Code that needs the model's limits and capabilities can query them programmatically through the Models API.